The owner of a secondhand bookshop wrote a C# routine that sends a stack of shelf-blurb prompts to Claude and then throws away whatever the call hands back. Now the routine has no way to ask how the job is going or to fetch the blurbs.

The missing handle is the return value. In the Anthropic C# SDK, `client.Messages.Batches.Create` starts a Message Batches job. It is awaited, takes a `BatchCreateParams` object and returns a batch object worth keeping:

```csharp
var batch = await client.Messages.Batches.Create(new BatchCreateParams
{
    Requests =
    [
        new()
        {
            CustomID = "book-1",
            Params = new()
            {
                Model = "claude-opus-5-6",
                MaxTokens = 1024,
                Messages = [new UserMessageParam { Content = "Write a shelf blurb for a sea-voyage memoir." }],
            },
        },
    ],
});
```

Two properties matter afterwards. `batch.ID` is passed to `Retrieve` for polling and to `ResultsStreaming` for output. `batch.ProcessingStatus` tells the routine whether processing has reached `"ended"`.